**Showing an old conversation without starting the agent**

When someone clicks an entry in a history sidebar, the app has to display that conversation in the main view, and no agent process is needed for that. The Claude Agent SDK writes each conversation to a JSONL transcript on disk, so display is a matter of reading it back. In Python (`claude-agent-sdk` v0.1.51 onward), the reader is `get_session_messages()`.

```python
messages = get_session_messages(clicked_id, directory=project_dir)
```

Here `clicked_id` is the selected session's ID and `project_dir` is its project directory. The returned list holds the user and assistant turns in order, ready to render.